**Q: Is there a ready-made way to have Claude sort new GitHub issues as they come in?**

Yes. The solutions guide for Claude Code Action (docs/solutions.md in the anthropics/claude-code-action repository) has a workflow called Issue Auto-Triage and Labeling, meant for automatically categorizing and prioritizing new issues. Claude Code Action is a general-purpose GitHub action that runs Claude Code on pull requests and issues. The triage workflow fires on the `issues` event with the type `opened`, and its job is granted two permissions:

```yaml
on:
  issues:
    types: [opened]

jobs:
  triage:
    runs-on: ubuntu-latest
    permissions:
      issues: write
      id-token: write
```

The step that runs Claude uses `anthropics/claude-code-action@v1`. According to the guide, the expected output is automatically labeled and categorized issues.